**I did set `human_review` to `disabled`, like you're supposed to, and got `approval_required`. Whose approval? I'm the admin!**

Anthropic's. Enterprise Frontier Safeguards (EFS, in beta) needs Anthropic Human Review off for a workspace that uses customer-owned storage, and `approval_required` means your organization doesn't have Anthropic's approval to turn it off. The Admin API can return this code on a request that attaches your bucket and on a Create Workspace request with the bucket attached. In the second case, the workspace isn't created.

A refusal from inside your organization looks different. On an attach request, `workspace_policy_violation` means your organization's own policy refuses the request, for example a policy that requires Anthropic Human Review.